Routes that send MCP tunnel traffic to in-cluster Services, such as `echo: http://hello-mcp:9000`, call for a look at the cluster's Service CIDR. Some managed Kubernetes distributions place it outside the standard private ranges, and the tunnel's upstream IP validation then needs extra configuration. In Anthropic's Helm chart for MCP tunnels, which are in research preview on Claude Platform, the setting to add to `values.yaml` in either install mode is `gateway.config.upstream.allowed_ips`.